**Claude Tag resources in Terraform: the complete-declaration rule**

Each of `anthropic_beta_claude_tag_slack_channel` and `anthropic_beta_claude_tag_slack_workspace` states the whole set of Claude Tag settings for a single Slack channel or workspace. Terraform therefore treats a missing setting as one to clear, not as one to skip. Once it is cleared, an inherited value takes effect. In a channel, that can be the value set on the workspace. A channel's reply mode is the one exception: omitting it doesn't clear it. The Claude Tag API behind these resources is a beta for Claude Enterprise organizations only.